To have an already uploaded file present in the sandbox from the start of a Claude Managed Agents session (beta), name it in the request that creates the session. Alongside the agent ID and environment ID, the Python call `client.beta.sessions.create` accepts a list of things to mount, called `resources`; the C# and Go SDKs capitalize it as `Resources`. Here `file` is the object returned by a Files API upload:

```python
session = client.beta.sessions.create(
    agent=agent.id,
    environment_id=environment.id,
    resources=[{"type": "file", "file_id": file.id, "mount_path": "/data.csv"}],
)
```